# Design note: rolling out Claude Approvals enforcement

**Context.** Our repository runs Claude Approvals, a GitHub check that reports who still has to approve a pull request. The policy in `.claude/approvals.yml` is in observe mode, where the check previews its decisions.

**Trigger.** We enforce once the check titles from observe mode match what our reviewers decide on the same pull requests. The comparison matters because enforcement gives the check real effect: it can block a merge, and Claude can approve where the policy allows.

**Decisions to settle first.** We name the files that need a person's approval regardless of Claude's findings, and narrow a rule's `paths` list to them. We write down which branches the check gates. We also agree to leave GitHub's required number of approvals alone during the switch and change it only after the final step.

**Sequence.** The four steps run in a fixed order:

1. Delete the `mode: observe` line and merge.
2. Rerun Approvals on the open pull requests.
3. Require **Claude Approvals** in GitHub.
4. Confirm that Approvals blocks a merge.

**Cost.** Our first rule lists Claude's review as advisory:

```yaml
  - purpose: "A change takes two people."
    paths: ["**"]
    verdict: { claude: comments, seats: 2 }
    advisory: [claude/code_review]
```

Naming `claude/code_review` under `advisory`, or in an `if` condition, means that we can be charged for a Code Review on opening a pull request and on every push. A rule can also read other classifiers. If we add `claude/diff` or a custom classifier, each run that calls a model adds a charge. Any custom classifier we write should set its `budget` key, which limits each of its runs.